The computer use toolset, `computer_toolset_20260801`, is declared in a Claude API `tools` array with its type and takes neither a `name` nor display dimensions.

```json
{
  "tools": [{ "type": "computer_toolset_20260801" }]
}
```

Coordinates are expressed in the pixel space of the screenshots that the application returns. A developer who wants to disable particular actions does so through the entry's `configs` field.